**Enrolling contacts in an Outreach sequence through Common Room contact-actions sends real messages straight away, doesn't it?**

It does. In the Common Room contact-actions skill, the enroll_in_sequence action puts contacts into a sequence, cadence or flow, and for those destinations messages go out now and on the sequence's schedule. Outreach is one of nine providers listed for this kind of enrollment. The others are Salesloft, HubSpot, Gong, Apollo, Groove, Nooks, Smartlead and Zoom Engage. The same action name also serves other destination types, such as HubSpot workflows and Salesforce campaigns, whose sending behavior the skill describes separately.